Need Claude to filter a fetched page with code before it enters context? The web fetch `type` must be `web_fetch_20260209` or newer, on Claude 4.6 and later models or Claude Mythos Preview. Bypassing cached content through `use_cache` raises the minimum to `web_fetch_20260309`. Setting `response_inclusion` raises it again, and a Messages API request that wants all three features uses `web_fetch_20260318`. On Microsoft Foundry, these newer versions require a deployment hosted on Anthropic, since Azure-hosted deployments are limited to the basic `web_fetch_20250910`.